**I've run Pages for years, and comparing a week-old post with a day-old one always skews things. Does the format review skill from Automations.app deal with that?**

It is built around that concern. The facebook-post-format-performance-review skill, in the Facebook Posts Skills - Automations.app plugin on the Claude marketplace, compares organic Facebook Page post formats and themes fairly. Its listing names two means of doing so: matched observation age, which compares posts observed at the same age, and explicitly scoped outcomes, which state what result is being measured. The comparison applies to organic Page posts only. Ads, Reels and publishing fall outside what the skill is for, so it is not intended for reviewing paid campaigns or Reels performance.